Marisol translates legal contracts as a freelancer, and during busy months she works past what her Claude Pro plan includes. She pays for the extra at the regular rate and wonders whether committing money in advance could make it cheaper.

Claude usage bundles fit this need. Usage credits pay for Claude use beyond a plan's included limits, and a usage bundle is a pre-purchased amount of those credits sold at a discount. The saving reaches up to 30% compared to standard usage credit rates, and it grows with the size of the bundle: 10% on the smallest, 20% on the middle one and 30% on the largest.

Marisol needs usage credits enabled first. She then opens Settings > Usage, clicks "Buy usage" and picks a size. She should choose an amount she expects to use, since bundle purchases are non-refundable.